How much traffic is covered when a company offers its customers zero data retention on Claude? The answer turns on where the requests run. An entire AWS account is the unit on Amazon Bedrock, so each account is set up individually. Coverage can extend across a full project on Claude Models on Google Cloud (Google managed), or a full subscription on Microsoft Foundry. The boundary is the workspace on three platforms: Claude Platform, Claude Platform on AWS, and Claude Models on Google Cloud (Anthropic managed). These units define the scope of ZDR for end customers.